An online ticketing marketplace calls Claude from services in several languages: a TypeScript storefront, a Go pricing service and a Ruby admin panel, among others. The platform engineer moving them from Amazon Bedrock to Claude Platform on AWS, the Anthropic-operated offering, needs a dependency list for every team.

The platform-specific SDK client is in beta. Outside Python, it comes from these packages:

| Language | Package |
| --- | --- |
| TypeScript | `@anthropic-ai/aws-sdk` |
| C# | `Anthropic.Aws` |
| Go | `github.com/anthropics/anthropic-sdk-go/v2/aws` |
| Java | `com.anthropic:anthropic-java-aws` |
| PHP | `anthropic-ai/sdk` |
| Ruby | `anthropic` |
| Rust | `anthropic --features aws` |

The storefront replaces `@anthropic-ai/bedrock-sdk` with `@anthropic-ai/aws-sdk`, and the pricing service imports the `v2/aws` path. PHP and Ruby use the same package names on Bedrock and on Claude Platform on AWS, so the admin panel keeps `anthropic` as its dependency, although its code still moves to the new client.